Opening a GitHub issue at `https://github.com/nf-core/<pipeline>/issues` is the last of three steps for someone who needs further help with an nf-core pipeline. It comes after reading the error details in `.nextflow.log` and then searching the nf-core Slack, whose link is https://nf-co.re/join. That order is the one laid out by the nextflow-development skill's troubleshooting reference in Anthropic's bio-research plugin.